**Design Note: Writing Checkability into Claude Skills**

A Claude skill is a set of written instructions that Claude opens when a job matches it. Claude Academy's AI Fluency for Scientists (beta) course asks that a skill be useful (needed, and needed often), a good use of what AI can do (reading, sorting, reshaping and drafting are among its strengths), and verifiable (you can tell whether the result is right). Four of the course's example skills show how wording in the instructions supports that third quality.

**Leave the data untouched.** Run clean-up reshapes a plate-reader export into well, sample, replicate and value columns, flags replicates more than 20% away from the others, and adds a summary row for each sample. It is told to change no values and to list rows it couldn't place, and you can spot-check the table against the export.

**Show the calculation.** Bench sheet reads a protocol and a sample count, then returns each reagent's volume with 10% extra. Because the arithmetic is displayed, every line can be checked.

**Limit the inputs.** Methods paragraph drafts the methods text for one assay from bench notes. It may use only what is written and must list what is missing, so the draft can be compared with the notes.

**Forbid guessing.** Action list pulls each action, its owner and its due date out of meeting notes. Its instruction is to write "unassigned" rather than guess. You were in the room, so you can tell what is missing.